The initiating-coverage skill's quality checklist, in Anthropic's anthropics/financial-services repository, makes clickable hyperlinks mandatory in an initiation report and allows no raw URLs anywhere. SEC filings link to the EDGAR viewer, earnings transcripts to Seeking Alpha or company IR (investor relations), press releases to the company IR page, and presentations to PDF URLs. Industry reports are linked if publicly available. Subscription data such as Bloomberg or FactSet is noted as "(subscription required)". Finally, 3-5 sample hyperlinks are tested with Ctrl+Click.